**Where does a slow tool's definition mention that it's slow?**

*Experienced with tool use, new to async tools. Is duration declared in the schema somewhere?*

In the documented Messages API example, only the plain-language `description` mentions it. The `run_tests` tool is a regular custom tool with three parts:

```json
{
  "name": "run_tests",
  "description": "Run the test suite of one package. A run takes minutes.",
  "input_schema": { "type": "object", "properties": { "package": { "type": "string" } }, "required": ["package"] }
}
```

The schema is an object with one required string, `package`. No field marks the tool as async. A call becomes async when your application answers it with a `tool_result` block whose `status` is `"running"`. The request also declares the wait tool, and the model must be Claude Opus 4.8 or newer. Only calls to custom tools that the request defines can be async.